During a change review, a junior administrator proposes deleting three lines from the device policy for the terminal assistant because their values are blank. "They don't set anything," he argues.

The blanks are deliberate. In the managed `env` block that connects the Claude Code command-line tool to Claude for Government (early access), these three variables are required and must be empty strings:

```json
"ANTHROPIC_CUSTOM_HEADERS": "",
"CLAUDE_CODE_EXTRA_BODY": "",
"CLAUDE_CODE_EXTRA_METADATA": ""
```

Fixing them as empty in managed settings means that neither a user's settings file nor a repository's settings file can change them. The pattern does not extend to proxy variables such as `HTTPS_PROXY`. On devices that connect directly, those are left out, because an empty value switches off a proxy that a user would otherwise use.